**Q: New to this. How do I ask for plugin usage on one particular day, and how far back can I go?**

Pass the `date` query parameter to the Claude API's Get Plugin Usage endpoint. It takes a UTC date in YYYY-MM-DD format:

```
GET /v1/organizations/analytics/plugins?date=2026-02-10
```

The day is a UTC day, not a day in your local time zone. The earliest value allowed is 2026-01-01, so dates in 2025 can't be requested. At the recent end, data is typically available with a 1-day lag. Use an API key with the `read:analytics` scope, and don't send `date` together with `starting_date`, which selects a date range instead.